Claude Haiku 4.5, Claude Sonnet 4.5 and Claude Opus 4.5 add the same number of tokens for the tool use system prompt, which the Claude API includes automatically when `tools` is used. With at least one tool provided, the count is 496 tokens for a `tool_choice` of `auto` or `none` and 588 tokens for `any` or `tool`. Availability differs for one of the three: Claude Sonnet 4.5 is retired, except on Amazon Bedrock (bedrock-runtime).